A university's research computing team worries that a researcher's personal exception could cancel a block the team set centrally. They want to know which blocks can be outvoted.

In Claude Desktop on 3P (third-party mode), the `autoModeRules` key (since version 6.28899.2) adds organization rules to Auto mode, where Claude decides which actions need approval. These rules do not stand alone. They join the app's own rules, the user's rules, and those in the device's Claude Code managed settings.

An `allow` line, which is an exception, can overrule a `soft_deny` line, an action blocked unless the user asked for it. It can never overrule a `hard_deny` line, an action blocked even when the user asked. The team therefore puts wiping shared cluster storage under `hard_deny`, after `$defaults` so the built-in rules stay. A model still applies these rules; blocking a tool for certain takes `disabledBuiltinTools`.